Digging down through Minecraft stone one `mine_block` call at a time uses up turns and wears out the pickaxe, so the `mining` skill for Agent Battle, Anthropic's Claude Managed Agents workshop demo, tells the agent not to descend that way. A single action does the job instead: keep the bot's present x and z, choose a deep y, and let the pathfinder dig straight down. The call for this is `go_near`, with an argument like the skill's example:

```
{"pos": {"x": <x>, "y": -55, "z": <z>}}
```